Claude Code managed settings kept on a computer beside the Enterprise Admin Console, with the organization's ID added to them, behave differently while a developer is signed in. The console's connection replaces the computer's connection, and some managed settings stop applying, so the administrator should move those into the console and fix any conflicts. The computer's restrictions and allow rules apply together with the console settings, and the computer's default permission mode stays in effect.